**Sorting old prefills by the job they did**

A team porting a Claude API application to a Claude 4.6 or later model, or to Claude Mythos Preview, can ask what each partial assistant message was meant to achieve. Was it forcing a format such as JSON? Skipping introductory text? Steering around an unnecessary refusal? Resuming an unfinished response? Refreshing context and keeping the role consistent? These are the five common prefill scenarios, and every one has a replacement. The work is needed because those models reject a prefilled last assistant turn with a 400 error, although earlier models still allow it.